**Finding a model for a 250K-token batch response**

A 250K-token response fits under only one ceiling on Claude Platform: the 300K that the extended output beta provides in batches. Nine models have it, all with a normal maximum of 128K: Haiku 5.5; Sonnet 4.6, 5 and 5.5; and Opus 4.6, 4.7, 4.8, 5 and 5.5. Six other 128K models have no listed ceiling for the beta, namely Claude Fable 5, 5.1 and 5.2 and Claude Mythos 5, 5.1 and 5.2.